# Questions and answers: what a colon means in a Claude Code command

Slash commands for Claude Code skills and custom commands sometimes contain a colon. The text before it can have several different origins.

**I see `/frontend:component`. Does it have to come from a plugin?**
No. Custom command files under `.claude/commands/` get colons from their folders. Claude Code takes the subdirectory path relative to `commands/`, swaps each `/` for `:`, and appends the file name minus its extension, so `.claude/commands/frontend/component.md` produces that command. A file directly in the folder has no prefix: `.claude/commands/deploy.md` is simply `/deploy`.

**Why does `/apps/web:deploy` keep a slash?**
That form belongs to a skill in a nested `.claude/skills/` directory, here `apps/web/.claude/skills/deploy/SKILL.md`. It appears when the skill's directory name clashes with another skill. The prefix is the subdirectory's path from the working directory, followed by the skill directory name.

**What does the prefix mean in `/my-plugin:review`?**
It is the plugin namespace. The file `my-plugin/skills/review/SKILL.md` gets that command. Setting `name: fancy` in its frontmatter changes the ending to `/my-plugin:fancy` and leaves the prefix in place, and bare `/fancy` also works if no other command has claimed it.

**My plugin's prefix shows up twice. Why?**
Check the skill's frontmatter and your Claude Code version:

```yaml
---
name: my-plugin:fancy
---
```

Versions v2.1.216 through v2.1.245 added the plugin prefix even when `name` already began with it. Starting with v2.1.246, Claude Code skips the second prefix, and this frontmatter resolves to `/my-plugin:fancy`.